The `tools` list renders first in a Claude API request, followed by `system` and then `messages`. Prompt caching matches on the prefix, so the tool list is part of the prefix for every later breakpoint. Adding, removing or swapping a tool therefore invalidates a `cache_control` breakpoint on the system prompt and also any breakpoint placed in the conversation, even when neither the system text nor the messages were edited.